Harness code and agent-generated code sat on separate branches in Anthropic's AWS re:Invent 2025 coding agent demo: the former on `kb/improved-harness`, the generated app on `agent-runtime`. The agent ran in `us-east-1` under the IAM execution role `claude-code-agentcore-role` and used the model `us.anthropic.claude-opus-4-6-v1`. These values reflect 2026-02-26 and come from the Key Config table of CLAUDE.md in riv2025-long-horizon-coding-agent-demo, which has since been archived.